**Just getting into images with Claude. What do the Claude Cookbooks have for reading pictures, and is there anything on making them?**

The Multimodal Capabilities category of the Claude Cookbooks (anthropics/claude-cookbooks on GitHub) handles both. For reading images, it has four vision notebooks: getting started with images, best practices for vision, interpreting charts and graphs, and extracting content from forms. For making images, it offers one recipe, `misc/illustrated_responses.ipynb`, which uses Claude together with Stable Diffusion for image generation. Since you are new, the getting started notebook is the obvious first one to open.